**A teammate is setting up workload authorization grants for our Claude Managed Agents, which run outside the Default Workspace. Which role does she need?**

She needs the Workspace Developer role in that workspace. Workload authorization grants (a request-only beta that lets an agent call an MCP server as itself) require permission to create vaults and credentials in the workspace where the agents run. The `developer` organization role carries that permission in the Default Workspace, and the Workspace Developer role carries it in other workspaces. To authenticate, she can use CLI sign-in, Workload Identity Federation, or a Developer API key. Admin API keys aren't supported for this.